**`effort` in the `model` object (Amazon Bedrock)**

`effort` is an optional key in the object form of `model` on the beta Create Agent endpoint for Claude Managed Agents on Amazon Bedrock. It sets how hard Claude works on each inference call. The value is a bare level string such as `"low"`, `"medium"` or `"high"`, or an object such as `{"type": "high"}`.

```json
{"model": {"id": "us.anthropic.claude-sonnet-5-5", "effort": "high"}}
```

Without `effort`, the model's default level applies if the model has one. An agent update that omits it and sends the stored model ID keeps the stored level, provided the model still accepts that level.